Which systems check Claude traffic for misuse when the safety data lives in your own cloud account? Anthropic's automated safety monitoring does that work, analyzing the data stored in your account so that your team can review any findings. Adding classifiers that you wrote yourself is not an option. This holds for Enterprise Frontier Safeguards (EFS), the beta offering that pairs customer-owned storage with review by people at your organization.